The settings screen of a subtitle localization product needs a model dropdown. Its translation agent runs on Claude Models on Google Cloud (Anthropic managed) and sometimes asks a stronger model for direction, so the developer wants to offer only models that support this.

That capability is the advisor tool: a faster executor model consults a higher-intelligence advisor model mid-generation. On this platform it is in beta on the Messages API, with these supported models:

- Claude Fable 5.2, Claude Fable 5.1, Claude Fable 5
- Claude Mythos 5.2, Claude Mythos 5.1, Claude Mythos 5
- Claude Opus 5.6, Claude Opus 5.5, Claude Opus 5, Claude Opus 4.8, Claude Opus 4.7, Claude Opus 4.6
- Claude Sonnet 5.6, Claude Sonnet 5.5, Claude Sonnet 5, Claude Sonnet 4.6
- Claude Haiku 5.5, Claude Haiku 4.5

Requests carry the beta header `advisor-tool-2026-03-01` and a tool of type `advisor_20260301` in `tools`.